On the 22nd of the month, a résumé-feedback service on the Claude API stops working entirely. A viral post drove heavy traffic, and the organization, on the Start tier, has now spent $500. The developer wonders whether waiting an hour will clear it.

An hour will not help. The organization has reached its tier's monthly spend cap, the maximum it can spend on the API in a calendar month, which is $500 USD on Start. Once the cap is reached, API usage pauses until 00:00 UTC on the first day of the next month. The resume time is in UTC, not the developer's local time zone.

The alternative to waiting is to request a higher limit sooner. Moving to a higher tier restores access, and the Build tier, for example, has a cap of $1,000 USD.